**Decision Guide: Branch Points in the close-month Skill**

Anthropic's small-business plugin includes close-month, a skill that closes the books, forecasts from them and publishes a packet. At several points it tells Claude which way to go.

**Is close-month the right skill?** It is when the owner says "close the month," "month-end," "close the books," "reconcile," or "send the close packet to my accountant," or asks why last month's revenue or margin moved. An owner who wants just the reconciliation and its flags, without a refreshed forecast or a distributed packet, is routed straight to the month-end-prep skill.

**How many ledgers are reachable?** With none, Claude is told to stop, because "Reconciliation without a ledger is not a close." It names the missing category and offers month-end-prep's CSV path rather than an incomplete packet. With two, it asks which holds the books being closed and records that ledger's name in the packet.

**Has an item been flagged?** Claude is told not to fix it automatically. It shows the gap, recommends an action and waits.

**Does a record look like a duplicate?** Both records are shown side by side, and deletion needs the owner's explicit confirmation.

**Has the owner signed off on the close?** If not, the forecast does not start. If flagged items remain open, Claude is told to name them and ask whether to forecast anyway. The skill's reasoning is that a forecast resting on uncategorized transactions rests on a guess, and the owner deserves to know which kind they are getting.